The Field monitor quickstart, one of the Claude Managed Agents templates, scans software blogs for a given topic and writes a weekly brief on what changed. It fits a team trying to stay current in a technical field that moves fast. The string `field-monitor` identifies it in two places: as its console key, and in the agent's metadata.

```yaml
metadata:
  template: field-monitor
```